Real-time removal of tool use or thinking from a Claude API context is compatible with zero data retention yet sits outside HIPAA readiness. An organization on Legacy ZDR or on the beta EFS ZDR can use these edits within its arrangement, while an organization relying on HIPAA readiness gets no coverage for them. The feature that applies tool use clearing and thinking clearing is context editing, configured with `context_management` in a `/v1/messages` request.